Someone who looks after security for several clients may want Claude to help rank those clients' risks, look into an incident, or prepare an update to send them. For clients whose security data is in Guardz, the Claude marketplace lists a plugin meant for this work. It makes that client data available to Claude live. The plugin is named Guardz, and its listing is at claude.com/marketplace/plugins/guardz.